AskUserQuestion is the tool that the phase 1 prompt of Anthropic's "How We Claude Code" workshop names for Claude's interview of the user. The prompt, kept in the anthropics/cwc-workshops repository, asks Claude to "interview me in-depth using the AskUserQuestion tool about what to build". It also gives the interview a focus: Claude is to concentrate on "pulling out any ambiguities to create a spec" for the bill-splitting app that the user wants to make.